A freelance grant writer is sent a link to a folder of instructions that a colleague built to teach Claude a drafting workflow. He doesn't know how to get it into his own account.

The folder is a skill, and Anthropic's "The Complete Guide to Building Skills for Claude" describes how individual users get skills under the distribution model current as of January 2026:

1. Download the skill folder.
2. Zip the folder, if needed.
3. Upload it to Claude.ai via Settings > Capabilities > Skills.

There is an alternative for people who work in Claude Code: they place the folder in the Claude Code skills directory instead. Since the grant writer uses Claude.ai, he downloads his colleague's folder, zips it if it isn't zipped already, opens Settings > Capabilities > Skills and uploads it there.